"Unlabeled: 41%" reads the tile on a language school's admin page, which counts claude.ai chats with no cost code. Teachers insist that they label nearly everything.

The tile treats every empty `tags` object as neglect, but the Compliance API for Claude Enterprise returns `{}` in other cases too. A deleted chat, one whose `deleted_at` is set, is still listed and has `{}`. So does a chat whose organization isn't eligible for tags, and so does a chat in a project. Since `tags` is never `null`, the value alone cannot tell these cases apart.

A fairer count in Python drops deleted and project chats first:

```python
unlabeled = [
    c for c in chats
    if c["tags"] == {} and c["deleted_at"] is None and c["project_id"] is None
]
```

Chats whose `organization_uuid` belongs to an organization that isn't eligible for tags should be excluded as well.